A UX designer is writing the waiting message for a page where teachers upload lecture videos for transcription. She asks the engineer how long a mid-sized video is likely to take.

The engineer quotes the hosted timings that the Scribe runbook in the partner-built Zoom plugin for Claude observed from its deployed Zoom Scribe sample. A ~17.2 MB MP4 completed in ~26s, a ~38.6 MB MP4 in ~26-37s, and a ~59.2 MB MP4 in ~32-34s on the backend. Some ~59.2 MB requests still surfaced as a frontend `504` even though the backend later completed with `200`. The runbook says to "Treat these as deployment observations, not hard API guarantees." The designer therefore leaves a promised number of seconds out of the message, and the engineer notes that a frontend timeout can hide a finished transcription.